In-place rewrites of per-turn content fall into three severity tiers under preserved thinking, the Claude API rule on Claude Fable 5.2, Sonnet 5.5+ and related models that the history before a `thinking` block must not change. Tier 1 is a date, counter or live state re-rendered into the system prompt, and the fix is to remove the edit. Tier 2 is tail state re-rendered every turn, which should be appended as new turns. Tier 3 is a pinned document rewritten every turn, where you measure the drops and decide.